**Packing a dependency into one big file**

Tired of findings about downloads, Oskar packs a mapping library and his own code into a single 600 KiB JavaScript file inside his plugin. He assumes the Claude plugin directory now has nothing to review.

He is partly right. When a package's code is bundled into the plugin, the finding about a launcher (a command such as `npx` that downloads and runs a package) or about an install no longer applies. A reviewer hold can still apply, though. Validation in the developer portal and the scan after submission check the bundled file like every other file in the plugin folder.

Those checks include the size limit: every file that isn't an image or font must be under 256 KiB. Oskar's 600 KiB bundle exceeds it, so the plugin is held for a reviewer with **Files or downloads the validator couldn’t inspect**.